**Q: I manage our developers' laptops. When someone signs in to Claude Code with an organization run from Anthropic's Enterprise Admin Console, what happens to the settings we manage on the machine?**

Claude Code 2.1.337 changed that sign-in to keep four things from the computer's managed configuration, under two different rules.

The computer's managed allow rules and its default mode are kept. Its status line and its MCP server list are also kept, but only unless the console has its own. In other words, the condition about the console applies to the status line and the MCP server list, while the allow rules and default mode are retained on signing in to an Enterprise Admin Console organization without that condition.